Aiko notices that logs from a few laptops at her game studio contain whole prompts typed into Claude Cowork, while logs from the other machines hold only timings and names. Nobody ever asked for the full text, and the extra volume clutters her searches.

Those laptops are probably running older releases. With OpenTelemetry monitoring for Cowork (Team and Enterprise plans), some older versions of Claude Desktop send content, which can include prompt text, Claude's responses, and tool inputs, when the `otlpContentCapture` device policy isn't set. Updating moves them to metadata only. To stop the content sooner, Aiko can use her device management tool to set `otlpContentCapture` to an empty list, written as exactly two characters:

```
[]
```

This works only on Claude Desktop versions that support the policy.